A credential leak on a Claude Enterprise MCP tunnel is handled before anything else. If one of the tunnel's credentials has leaked, respond to the leak first and return to expiry tracking, renewal checks or configuration changes afterward. A research preview tunnel gets no exception: the leak response also comes ahead of the guidance on upgrading from research preview.